The platform team at a publishing house put its manuscript-feedback agent behind a company relay that forwards model calls. The relay's address is right and its credential is valid, yet each turn fails. In the relay's log, the developer finds entries rejecting a portion of each incoming request.

This setup is self-hosted Claude Managed Agents with a model gateway, the service that sits between the server and the model. When the gateway's log shows that it refuses part of the request, the gateway is what needs changing. Self-hosted Claude Managed Agents has a set of model gateway requirements, and the fix is to make the gateway meet them.

Streamed calls are one case with a fallback. If the gateway refuses them and can't be made to accept them, streaming can be turned off on the server, which requires the `gateway` provider.